**I add and drop tools between turns depending on what my agent is doing. I assumed the tool list had nothing to do with prompt caching, yet my cache keeps missing. Why?**

That assumption is the problem. On the Claude API, prompt caching works by matching a prefix of the request, and adding or removing tools partway through a session invalidates the cache. If your agent needs different tools at different moments, let it discover them dynamically with tool search, the feature in which Claude searches your tool set and loads only the relevant schemas. Tool search appends each newly loaded definition instead of swapping definitions in and out. Because the earlier content is left unchanged, the prefix that was already cached is preserved.